**Troubleshooting: changing repositories or tokens after a Managed Agents session has started**

These entries cover GitHub repositories mounted as resources on a Claude Managed Agents session, a feature in beta on every model.

**"I need a repository that I did not mount."** The running session cannot take it. Repositories are attached for the session's whole lifetime, so changing the mounted set means creating a new session whose `resources` array lists every repository the work requires.

**"I have to replace the GitHub token, and the session is still working."** A new session is unnecessary here. Listing repository resources and rotating their tokens both work after creation. In Python:

```python
listed = client.beta.sessions.resources.list(session.id)
repo_resource_id = listed.data[0].id

client.beta.sessions.resources.update(
    repo_resource_id,
    session_id=session.id,
    authorization_token="ghp_your_new_github_token",
)
```

`listed.data[0]` is the first resource returned, and `update` takes that resource's ID.

**"The list method is not found in my SDK."** Check the spelling for your language. TypeScript and Ruby match Python with `client.beta.sessions.resources.list()`. Go and C# capitalize each part: `client.Beta.Sessions.Resources.List()`. Java and Rust chain method calls, giving `client.beta().sessions().resources().list()`. PHP writes `$client->beta->sessions->resources->list()`, and the CLI command is `ant beta:sessions:resources list`.

**"I cannot read the old token back to compare it."** The `authorization_token` is never echoed in API responses. Supply the new value through the update call shown above.